**I need an allowlist of Claude models that take a system message partway through a chat. Do `clear_at` and tool changes need their own lists?**

A single list serves all three features. Mid-conversation system messages are accepted by:

- **Opus:** Claude Opus 5.6, Opus 5.5, Opus 5, Opus 4.8
- **Fable:** Claude Fable 5.2, Fable 5.1, Fable 5
- **Mythos:** Claude Mythos 5.2, Mythos 5.1, Mythos 5
- **Sonnet:** Claude Sonnet 5.6, Sonnet 5.5
- **Haiku:** Claude Haiku 5.5

Claude Sonnet 5 is excluded, even though Opus 5, Fable 5 and Mythos 5 qualify. Mid-conversation tool changes and turn-scoped (`clear_at`) system messages, both in beta, follow the same model list. Platform limits can narrow it: on Amazon Bedrock, the InvokeModel API takes mid-conversation system messages on fewer models, and the Converse API takes none.